**Q: Our plan was one Messages API request where Claude gets strategic advice, then a second request carrying the real tools. Is that split required?**

No. The advisor tool (type `advisor_20260301`, in beta under the header `advisor-tool-2026-03-01`) goes in the same `tools` array as everything else, whether those are server-side tools such as web search or client-side tools that you define.

The executor, which is the faster model doing the task, can search the web, consult the higher-intelligence advisor model and call your custom tools within a single turn. Having them together is useful because the plan that the advisor returns can shape which tool the executor picks next. One request with one array covers what your two requests were meant to do.